`claude-opus-4-6` as the executor (the model doing the task) in the Claude API's beta advisor tool can consult any of these advisors for mid-generation guidance: Mythos and Fable 5.2, 5.1 and 5; Opus 5.6, 5.5, 5, 4.8, 4.7 and Claude Opus 4.6 itself; Sonnet 5.6, 5.5 and 5; and Haiku 5.5. Claude Sonnet 4.6 is missing from that list. Setting `claude-sonnet-4-6` as the advisor for an Opus 4.6 executor returns a `400 invalid_request_error` that names the pair.